**I'm new to this. What's the bare minimum a skill needs before I can serve it from my MCP server?**

Under the Model Context Protocol (MCP) Skills Extension, SEP-2640 (created 2026-04-23), the skill MUST conform to the Agent Skills specification. That means a directory that MUST have a `SKILL.md` file at its root, and the file MUST begin with YAML frontmatter containing at least `name` and `description`:

```
---
name: git-workflow
description: Describes the steps of a git workflow.
---
```

The value of `name` is the skill name, `git-workflow` in this example. Both fields follow the definitions in the Agent Skills specification. SEP-2640 records the design as accepted, so check the current MCP specification for authoritative requirements.